**I'm putting Zoom meetings inside an Electron desktop app. Does the login-to-the-SDK part all happen in the app, or do I need a server too?**

You need both, according to the Authentication Pattern example for the Zoom Meeting SDK on Electron. That example ships in the partner-built Zoom plugin in Anthropic's knowledge-work-plugins GitHub repository. It divides authentication between two parties. A backend generates the Meeting SDK JWT (JSON Web Token, a signed token). The Electron app receives that JWT and uses it to authenticate with the SDK before it joins or starts a meeting. The backend is the producer of the token, and the desktop app is its consumer.